`agent_state.json` is the file through which the agent's state machine is managed in Anthropic's archived riv2025-long-horizon-coding-agent-demo, a system that builds full-stack applications from GitHub issues. The agent has five states: `continuous`, `run_once`, `run_cleanup`, `pause` and `terminated`. Two functions in `claude_code.py`, the agent session manager, handle the transitions between them: `read_agent_state()` and `write_agent_state()`. The onboarding guide lists this state machine among the key design patterns.